**Choosing between a session, the test command and the receiver's owner**

Does your MCP receiver require a vault credential to list tools? If so, a session on your self-hosted Claude Managed Agents server is the way to test it. The command-line test can't pass there, because `cma-server check-gateway` sends no vault credential at all.

Do you also need to know that the receiver turns away a vault credential sent with no agent token, the signed JWT that names the agent? Only the owner of the receiver can confirm it, since neither a session nor `check-gateway` demonstrates that rejection.